A programmer building a fitness-class recorder needs a Stop button that ends the flow of pictures from the instructor's camera. With the Zoom Windows Meeting SDK, stopping raw video capture takes two calls. The app first unsubscribes from the user's video stream through the video helper, then stops raw recording through the recording controller. The Zoom plugin's raw video capture guide tests each pointer before using it:

```cpp
// Unsubscribe from video stream
if (videoHelper) {
    videoHelper->unSubscribe(userId, RAW_DATA_TYPE_VIDEO);
}

// Stop raw recording
if (recordingCtrl) {
    recordingCtrl->StopRawRecording();
}
```

Here `userId` identifies the participant whose video was subscribed, and `recordingCtrl` is the `IMeetingRecordingController`. `StopRawRecording()` is the counterpart of `StartRawRecording()`, which must be called before video data can be captured.